Start order matters for a self-hosted Claude Managed Agents (beta) worker: directory first, worker second. The directory has to be present already, and on a new host the worker's user needs permission to write to it. This is the worker's working directory, and sample workers set it to `/workspace`. A read-only root volume rules out that location on macOS, where `~/workspace` is the directory to make. Pass that one as a full path, because the SDK leaves `~` unexpanded.